**Side by side: the two workspace creation paths for Enterprise Frontier Safeguards**

On Claude Platform on AWS, the order of setup for Enterprise Frontier Safeguards (EFS, in beta) turns on one question: does the organization have a Legacy Zero Data Retention (ZDR) arrangement? Both paths create the workspace on the Workspaces page of the Claude Console, https://platform.claude.com/settings/workspaces.

| | With Legacy ZDR | Without Legacy ZDR |
| --- | --- | --- |
| Comes first | The bucket, which should pass **Test setup** | The workspace |
| **Enterprise Frontier Safeguards** card at creation | Select it | Leave it unselected |
| Bucket | Chosen under both storage settings while creating the workspace | Added after the workspace exists |

**With Legacy ZDR.** The card has to be chosen at creation, since the Claude Console won't let you select it for an existing workspace on **Legacy ZDR**. Contact your Anthropic account team when the card or bucket can't be selected or the workspace doesn't finish being created. To use your own key, create and register it, and attach it on the workspace's Data retention page (https://platform.claude.com/data-controls/retention).

**Without Legacy ZDR.** The card needs a bucket that you haven't added yet, which is why it stays unselected. The new workspace should receive no requests until you turn on EFS for it.

**Common to both.** The workspace's **AWS region** can't be changed later. Anthropic recommends `us-east-2` for it to avoid network transfer costs, though that choice isn't required. Keep it distinct from the recommendation for the Amazon S3 bucket, which is `us-east-1`.